Retrying has not helped a subtitle-timing tool for a video studio. Every attempt to trade its SPIRE token for Claude API access comes back as a `401`, and the developer has started adding debug prints in the hope of finding a hidden reason in the response.

That response is opaque: a failed Workload Identity Federation exchange can return `401` `authentication_error` with the message `Authentication failed`. The deny reason is recorded elsewhere, on the authentication history page of the Claude Console at `platform.claude.com/keys/workload-identity?tab=history`.

On the SPIRE side, the most common cause is that SPIRE Server's `jwt_issuer` setting differs from the URL registered as the federation issuer. `jwt_issuer` fills the `iss` claim of each JWT-SVID, the signed identity token the workload presents. Decoding a freshly fetched JWT-SVID and comparing `iss` with the registered `issuer_url` shows whether this is the problem.